**The query loop of the Rust MCP tutorial client**

The Rust client from the Model Context Protocol (MCP) "Build an MCP client" tutorial handles each query as a loop. It sends the query and the server's tool definitions to Claude. Every tool Claude requests is executed through the MCP session, and structured results are validated against their output schemas. The results, including failures marked with `is_error`, go back together with Claude's own blocks, unchanged. The cycle repeats until Claude answers without a tool call or the `MAX_TOOL_TURNS` limit is reached, and the collected text is then displayed in the terminal.